**What would it cost to have an LLM review the cases in my Claude API eval, and can I reuse an audit prompt as is?**

Budget roughly N cheap-model calls for N cases. A per-case auditor sends each case through its own isolated model call with a tight audit prompt, collects a structured verdict from each call, and aggregates the verdicts. An eval of 1,200 cases therefore takes about 1,200 calls, and the cost should be agreed before the run starts. The method is intended for sets beyond a few hundred items.

As for reuse, adapt the prompt's field names to your eval's schema. A template with `{prompt}`, `{gold}` and `{grader_description}` placeholders has to be mapped to whatever your cases call those things.